**Q: Our integration has always read `id` from the response when it removes an organization member via the Claude API. That's still the right field, isn't it?**

It still appears in the response, but it is deprecated. In the object returned by the Claude API's Remove User endpoint (`DELETE /v1/organizations/users/{user_id}`), `id` holds the ID of the User, and the field to use instead is `user_id`.

Switching won't change the data your integration sees, because `id` always has the same value as `user_id`:

```json
{
  "id": "user_01WxYzAbCdEfGhJkMnPqRsTu",
  "type": "user_deleted",
  "user_id": "user_01WxYzAbCdEfGhJkMnPqRsTu"
}
```

Update the code that parses this response so that it reads `user_id`.